**What do I actually end up with after running the skill-creator's init script?**

The `init_skill.py` script in the skill-creator skill, from Anthropic's financial-services repository, is run like this:

```bash
scripts/init_skill.py <skill-name> --path <output-directory>
```

It does four things. It creates the skill directory at the path you specify. It generates a SKILL.md template with proper frontmatter (the YAML metadata at the top of the file) and TODO placeholders. It creates the example resource directories `scripts/`, `references/`, and `assets/`. Finally, it adds example files in each directory that can be customized or deleted. After initialization, you customize or remove the generated SKILL.md and the example files as needed.